**I set a small session budget, and a workflow run on our self-hosted Claude Managed Agents server blew past it by several times. Isn't the budget a hard stop? Is this a bug?**

That is how budgets behave with dynamic workflows (beta), where an agent's script starts many agents in one session. When the session reaches its budget, each agent that is running finishes the model request it has in progress. With many agents active, those final requests add up, and a run can spend several times a small budget.

The budget still limits cost, just not as a hard cap. For a smaller overrun, let fewer agents work at once by lowering `workflows.max_live_threads_per_run` and `workflows.max_live_threads` in the server's settings file, then apply the change.